A process consultant is drawing a flowchart for a health plan and needs to mark where the software works and where a staff member has to step in.

The Prior Authorization Review Skill in Anthropic's Claude for Healthcare plugin divides prior authorization review into two subskills. Subskill 1, Intake & Assessment, gathers and evaluates the request and produces a recommendation. Subskill 2, Decision & Notification, finalizes the authorization decision with human oversight and generates the notification for the provider. Each has its own human decision point, so the chart needs two. At the first, the professional reviews the AI recommendation and supporting evidence before moving to the decision phase. At the second, the professional must explicitly confirm, reject, or override the recommendation, and no decision is finalized without that action.